**Walk me through the grouping in the Security posture burst query?**

*I get that it's about volume, but I want to port it faithfully.*

Here is Anthropic's sample, which reads Compliance API Activity Feed activities:

```sql
type == "org_security_control_attestation_updated"
AND actor.type == "user_actor"
| group by organization_uuid, actor.user_id over a sliding 1 hour of created_at
| where count(distinct id) >= 10
```

It keeps attestation changes made by people, groups them per organization and per person over a sliding hour of `created_at`, and fires at 10 distinct `id` values. The aim is to flag one person making more changes in a short time than is usual for you. Both the 10 and the 1 hour are examples, so pick them from your own activity. Deduplicate by `id` before any rule counts activities.